On a podcast hosting site, Claude writes show notes as JSON with a summary, a list of topic tags, and a category. The team streams the answer and notices that the tags pop in together. After moving to Amazon Bedrock, they see the long summary appear in one jump too.

This is expected behavior for streamed JSON outputs, the feature that holds Claude's response to a schema set in `output_config.format`. A long string usually streams word by word after its first 200 bytes, but three kinds of value can arrive all at once:

* A list of strings or numbers, such as the tags
* A string whose schema uses `enum`, `const`, `format`, or `pattern`, such as a fixed-choice category
* Any long string on Amazon Bedrock or on Claude Models on Google Cloud (Google managed)

The interface should accept a complete value in one piece for these fields.